**Q: I've only ever called Claude at api.anthropic.com. Is the Messages API request different when I go through a cloud provider?**

Partly. The beta Create a Message endpoint of Anthropic's Messages API has curl examples for several cloud platforms besides the direct Claude API. They include Claude Platform on AWS, Google Cloud (Anthropic managed), Microsoft Foundry and Google Cloud (Google managed). The URL and the authentication method vary among them: AWS SigV4 signing, a gcloud bearer token for both Google Cloud options, or an `api-key` header on Foundry. Google Cloud (Google managed) has one more difference. There the model ID moves into the URL and the API version moves into the JSON body, while the other three keep `model` in the body and the version in a header.